**Q: Wouldn't one big Claude Tag bundle be simpler? Why split access into several?**

Separate bundles let you grant access by capability and combine it differently per Slack channel. A bundle is a named set of connectors and other access that Claude Tag uses wherever it applies. Suppose you create `data-readonly`, `github-write`, and `monitoring`. You can then give `#platform-eng` all three, give `#gtm-analytics` just `data-readonly`, and give `#incidents` `monitoring` together with `github-write`.

Maintenance benefits as well, because each credential is defined in a single place. When a Datadog key needs rotating, you edit the one bundle that holds it and leave the other bundles untouched.